When a district manager tells a merchant agent something, that fact should not come back when a store manager uses the agent. Preventing this takes a separate memory profile for every operator and reads that honor the permissions of whoever is asking. An account is the wrong unit for this, since several operators often share one merchant login. Keying memory by person is the practice that Anthropic's guide to the anatomy of effective commerce agents recommends for merchant-facing agents.